A `user` message holding `tool_result` blocks, which return tool output to Claude, satisfies the "follows a user turn" requirement for mid-conversation system messages in the Claude Messages API. A mid-conversation system message is an entry with `role: "system"` inside `messages`, available on supported models such as Claude Opus 5.6. An agentic loop can therefore deliver its tool results, append the system message, and request Claude's next turn. One step earlier is too early: a system message with content that sits between the assistant's `tool_use` block and the `tool_result` answering it produces a 400 error.